The `running` status of a Claude Managed Agents (beta) session covers the time in which a workflow run is running. A workflow run is the execution of a program that the agent wrote to direct many agents, each working in its own session thread. Expect the status to hold even at moments when none of those threads is working. The session changes to `idle`, with stop reason `requires_action`, when two conditions meet: no thread is working, and a thread is waiting on your client.